**Embedded instructions in another author's artifact**

A page written by somebody else may contain instructions buried in its content. When Claude Code reads such an artifact, the resulting summary calls those instructions out and does not pass them along, because the page is handled as untrusted content. This handling shipped on September 8, 2026 in Claude Code 2.1.265, as an improvement to the Artifact tool.